Client-side fallback, the beta SDK middleware on Claude Platform that retries refused requests on developer-listed models, supports twelve models. The Fable models are `claude-fable-5-2`, `claude-fable-5-1`, and `claude-fable-5`. The Mythos models are `claude-mythos-5-2`, `claude-mythos-5-1`, and `claude-mythos-5`. The Opus models are `claude-opus-5-6`, `claude-opus-5-5`, and `claude-opus-5`. The list is completed by `claude-sonnet-5-6`, `claude-sonnet-5-5`, and `claude-haiku-5-5`.